**I've been joining an MCP Working Group's calls for a few weeks and reviewing some drafts. How do I get to be counted as a proper member?**

The level you want is WG Member, the tier for sustained contributors who count toward quorum in Working Groups. SEP-2149, the Final Model Context Protocol governance proposal created 2025-01-15, lists four requirements. You need sustained participation over 3 months, so a few weeks is not yet enough. You need meaningful contributions, which can be code, spec text, reviews or documentation. An existing WG Member or Lead must nominate you. Finally, no Lead, Core Maintainer or Lead Maintainer may object within 7 days. The same path applies in Interest Groups that have adopted the WG Member tier.